Anthropic's ap-processor skill for the Small Business plugin separates approval to code and file bills from approval to pay them. Claude is told to stage bills as unpaid and then ask about payment on its own, as in the skill's good example:

```
19 bills staged in QuickBooks, USD 41,208, all as unpaid.
Separately: 11 of them are due or discountable this week, USD 22,140.
Want me to build that payment run?
```

The bad example stages the 19 bills and schedules a Thursday payment run without asking.